When a user asks for an unrelated task in a Claude Desktop Code session, the outcome follows a choice in Settings > Claude Code. That choice came with Claude's ability to run a task in its own session, listed below the original in the sidebar and reporting back to it. The feature is nested sessions, added to local and SSH sessions in v2.42304.0 on 2026-10-15 and brought to third-party deployments in v3.1623.0 (2026-10-20).